A ski resort's operations agent kicks off checks of lift sensors and snow reports, then goes quiet for a minute. The developer wonders whether it has crashed, since yesterday it spoke again instantly after a similar step.

Both patterns are normal for Claude Managed Agents with async tools (beta, header `managed-agents-2026-04-01`), where the agent starts scripts that make its tool calls. After a response that only starts scripts, or that uses no tool, the agent waits. The wait ends when a script gives output, a script ends, or a message arrives. A call that becomes an MCP Task can end it as well.

An instant follow-up has its own causes: the agent continues immediately if a script fails to start or if the response that starts scripts is cut off. For earlier updates, the scripts can print progress, since output ends the wait.